Each evening, a school-bus routing company's scheduler prepares identity tokens for the next morning's jobs and stamps each one as issued at the planned start time. When a parent-notice job starts ten minutes early, it cannot get Claude API credentials.

Workload Identity Federation checks a JWT's time claims when it exchanges the token for an Anthropic access token. The issue time `iat` must not be in the future, and the expiry `exp` must be in the future. Anthropic allows 30 seconds of clock-skew leeway on `exp`, `nbf` and `iat`, which does not cover a ten-minute gap.

Stamping the true evening time raises another limit: `exp` minus `iat` cannot exceed the issuer's maximum lifetime. That maximum is 1 hour by default and is configurable for each issuer in the Claude Console. Issuing the JWT when the job starts, with a lifetime inside the maximum, satisfies all three checks.